Support tickets pile up on Henrik's desk whenever developers install Claude Code add-ons from an outside catalog that nobody at his company maintains. He also dislikes add-ons that install by running whatever command the catalog specifies. At the same time, the on-call team has asked him to let messages be pushed into their sessions.

Three Claude Code keys cover this list. `blockedMarketplaces` blocks plugin marketplace sources for the organization, which handles the unmaintained catalog. `disableCommandPluginSources` blocks plugins that install by running a marketplace-declared command. `channelsEnabled` allows channels for the organization, which answers the on-call request, since channel plugins are the ones that can push messages.

All three work only in managed settings, the configuration an organization deploys. The on-call team cannot enable channels from `~/.claude/settings.json` or a project file; Henrik has to set these keys centrally.